**I just switched on the option that lets Anthropic use my chats to make Claude better. How long do they keep that stuff, and does it reach back to all my old conversations?**

On Claude Free, Pro or Max, if you allow Anthropic to use your chats or coding sessions to improve Claude, it may retain that data for up to 5 years in its model training pipelines. The data is kept in a de-identified format. This 5-year period does not reach back to every old conversation. It applies only to chats that are new, or that you resume, after the model training setting has been enabled. An older chat comes under the period if you pick it up again after turning the setting on.